Citations with web search are the subject of a note on Anthropic's Structured outputs page for the Claude API, and that note is limited to models later than Claude 5.5. It doesn't describe Claude Mythos Preview. It also doesn't describe any model with a version number of 5.5 or lower, a group that includes Claude Haiku 5.5, Claude Fable 5.2 and Claude Sonnet 4.6.